**Seeing archived service accounts in Terraform**

Archived service accounts are left out by default when the Anthropic Terraform provider lists service accounts. Bringing them into the results takes one optional Boolean setting on the `anthropic_service_accounts` data source, and that setting stays false unless a configuration changes it. Its name is `include_archived`. The block below writes out the default value explicitly, which has the same effect as leaving the line away.

```hcl
data "anthropic_service_accounts" "active" {
  include_archived = false
}
```